An engineer at a bug-tracking startup uses Claude Managed Agents in the product. Now he has 8,000 old tickets to label by component, and he hopes to hand them all over at once, collect the answers later, and pay the half price he has heard about.

That discount belongs to batch processing with the Message Batches API, and batch processing is not available for Managed Agents. It works with Messages API requests only, on the Claude API, Claude Platform on AWS, and Claude Models on Google Cloud (Anthropic managed).

The way forward is to write the labeling job as Messages requests: one request per ticket, each with a unique `custom_id` such as the ticket number, submitted to `/v1/messages/batches`. Every request is handled independently, and usage is billed at 50 percent of standard API prices. He matches results to tickets by `custom_id`, since order is not guaranteed.